A wedding planner asks Claude for a client presentation with titles in Georgia, the typeface on her stationery.

Under the pptx skill in Anthropic's anthropics/skills repository, Claude uses a requested font where the user asked for it, even one outside the skill's safe list. It sizes those text containers with extra slack, about 10%, and does not trust QA text-fit on them. The reason is that QA, the skill's visual check, renders slides in LibreOffice, and the preview of such a font is approximate.

Georgia is on the skill's QA-unreliable list, whose substitutes have different widths, along with Trebuchet MS, Impact, Arial Black, Garamond, Consolas and Palatino Linotype. Calibri Light is treated the same way because its substitution varies by environment. The skill considers these fonts fine for titles and accents with slack.